A mishandled claim and a price rise above 10% within a year are the only two things that make customers leave an insurance carrier, and property and casualty carriers, with long-term margins of 1%, can afford neither. Slow settlement adds expense as well, since a claim that stays open longer costs more even when claim type is accounted for. These statements come from Anthropic's customer case study on DXC Technology.